Opus 4.6, Sonnet 4.6, Haiku 4.5 and earlier models keep their own default for how thinking text is returned when a Python Agent SDK app reaches them through a provider such as Amazon Bedrock or Google Cloud's Agent Platform. For earlier models that it recognizes on such providers, Claude Code leaves one setting out of what it passes along. The setting it withholds is `display`, the `ThinkingConfig` field whose values are `"summarized"` and `"omitted"`.